Meir Amiel of Salesforce offered advice to security leaders weighing frontier AI in an interview Anthropic published on December 18, 2026: "Don't stop at the policy level. Dig into the architecture and ask the hard questions." He named four such questions. They are who holds the keys, where the data actually lives, whether an operator can get into a running system without the customer knowing, and what happens if the software itself fails or is compromised.